Centers of excellence, as Anthropic's Enterprise AI Transformation Guide defines them, are specialized teams dedicated to sustaining and expanding an organization's AI capabilities. The guide gives them three functions. They develop best practices for implementation across functions, which ensures consistent approaches and knowledge sharing. They provide technical support and troubleshooting when users encounter challenges. They also experiment systematically with new use cases.